**Q: I'm new to spreadsheet modeling. When the model-builder agent from Anthropic's financial-services repo builds a 3-statement model, what do the different font colors mean?**

The colors show what kind of content a cell holds. The code is set in `references/formatting.md`, the formatting standards reference of the 3-statement-model skill, which is part of the model-builder agent plugin in the GitHub repository anthropics/financial-services.

- Blue font marks hard-coded inputs, meaning values typed in directly.
- Black font marks formulas.
- Green font marks links to other sheets.
- Check cells are red if there is an error and green if balanced.

A blue number is therefore one that was entered rather than calculated, and a green-font figure outside a check cell is pulled from a different sheet.